"Sign out" in the Claude for Microsoft 365 add-in is the remedy when a member picked the wrong one of an admin's organizations and now sees "Claude isn't available for your organization here". The member selects "Sign out" and signs in again, this time choosing the organization that is set up in the Enterprise Admin Console for add-in sign-in. In the browser's organization list, that organization shows "Enterprise 3P" under its name.